**Q: What does `--skip-gate` leave behind when I pass it to `/demand-draft` in the claude-for-legal litigation-legal plugin?**

It leaves a note in the draft file. The flag refers to the pre-draft gate, the checklist that the skill runs before drafting a demand letter. It covers the privilege filter, admission risk, accord-and-satisfaction, FRE 408 posture, waiver scan, tone and factual accuracy. The skill's argument hint shows the flag:

```
[slug] [--skip-gate] [--version=N]
```

Bypassing the pre-draft gate is nonetheless listed among the things that the skill does not do. Even when it is run with `--skip-gate`, the skill tells Claude to note in the draft file that the gate was skipped and why.